**Q: I'm new to all this. pip installed esptool on my Windows PC but printed a warning about PATH. Do I have to fix that before the m5-onboard skill can flash my M5Stack?**

No, the skill works without that fix. On Windows, `pip install --user esptool` places the executable in `%APPDATA%\Python\Python3XX\Scripts\`. When that directory isn't on PATH (the list of folders Windows searches for commands), pip prints a warning and other tools don't pick up the install.

The m5-onboard skill, part of the cwc-makers plugin, accounts for this. Its `detect.py` script looks in `%APPDATA%\Python\Python3XX\Scripts\` directly as a backstop, so onboarding proceeds even with PATH unchanged. The PATH issue matters if you call esptool yourself outside the skill or use other tools that need to find it.